**Staging and production each run an MCP tunnel for Claude Enterprise in their own cluster. Can I generate two setup tokens and point both at the same certificate authority?**

No. A setup token doesn't allow several clusters to share one certificate authority (CA). With a setup token, the tunnel stack's setup component creates and adds the CA, so you don't supply it.

To put staging and production under a common CA, use your own certificates. You create the CA, and an Owner or Primary Owner adds it in claude.ai. Two options work this way: "your own CA", where the setup component still issues and renews the proxy's server certificate, and "your own server certificate", where you do that work.